**Compiler never asks me to catch anything from Claude calls. Why?**

*First week with the Anthropic Java SDK. No `throws` clause needed, no forced try/catch. Intentional?*

Yes. A checked exception is one that the Java compiler requires you to catch or declare, and the Anthropic Java SDK doesn't use them. They are widely considered a mistake in Java, and Kotlin omitted them for that reason. The SDK's objections are four:

1. Handling them is verbose.
2. They push error handling to the wrong level of abstraction, where nothing can be done about the error.
3. Propagating them is tedious.
4. They fit poorly with lambdas.

The third and fourth points share a cause, known as the function coloring problem.